**Q: With a GitHub MCP setup, who actually contacts GitHub? Claude? My server? The client?**

None of those three. In a Model Context Protocol (MCP) flow, the MCP server makes the actual request to the external service.

Take a user who asks "What repositories do I have?" The MCP client, which is the bridge between your application server and MCP servers, sends a `CallToolRequest` (the message that says to run a tool with given arguments) to the GitHub MCP server. That MCP server makes the request to GitHub to fetch the user's repositories. When GitHub responds with the repository data, the MCP server wraps it in a `CallToolResult` and sends it back to the MCP client.